**The "remote-control" shape of the Managed Agents TypeScript MCP server**

"Remote-control" is how the README of the Claude Managed Agents TypeScript MCP server quickstart (anthropics/claude-quickstarts) describes its design: every agent the server's credentials can reach is driven through the raw session primitives. The README recommends it for operating your own workspace from a chat window. It contrasts this with another common shape, in which one agent is published as a purpose-built tool such as `ask_research_specialist`, with per-caller keys and a continuation token for turns that outlast the client's timeout, and says to build that one for handing a single agent to other agent platforms.